The seller in a deal keeps adding files to the shared online repository, and a junior lawyer on the buyer's side logs in several times a day, worried that an important document will slip past him.

Corporate Legal, a plugin in the Claude marketplace, includes a component named dataroom-watcher that covers this chore. The repository is the virtual data room, or VDR, where deal documents are shared. The plugin's listing says dataroom-watcher monitors the VDR for new document uploads and flags new uploads that match high-priority categories. It also posts closing checklist status on a schedule, the closing checklist being the list of items to finish before the deal closes. The listing gives trigger phrases for it, including "what's new in the data room" and "VDR updates", so the lawyer can use either wording to invoke it.